**Predicting a 400 for thinking type 'between_tools'**

A 400 from a Claude model for sending thinking type 'between_tools' corresponds exactly to a false value in one key of the Claude Models API. A true value there is no guarantee of success, since other causes of rejection remain: the request might use an effort level that the model disallows when thinking is off. The key to check is `between_tools` in the `ThinkingTypes` object, shown here for a model that returns the 400.

```json
{ "between_tools": { "supported": false } }
```